The line "answer directly without deliberating" works differently across two models. Claude Fable 5.1 usually complied with it. Claude Fable 5.2 keeps thinking despite it when effort is `medium` or higher. Effort is the level that sets how much the model thinks and how many tokens it uses, and it is the control to adjust instead. During migration, delete prompt lines of this type and choose a lower effort level for Claude Fable 5.2.